# Questions and Answers: How Claude Handled Uncertainty at Carvana

Anthropic's case study of Carvana, the online car retailer, records several moments when the evidence was missing, misleading, or changed. Most involve Claude Tag, an AI that works in Slack and defaulted to Opus 5 at the time of the case study. One involves the Fable model.

**What happened when the logs were not enough?**
On the customer verification team, an odd weekend deployment could not be explained from the existing logs. Claude Tag did not give up; it opened a pull request to add better logging.

**Did Claude Tag ever reverse itself?**
It did during the wholesale platform team's two-week test. After triaging a build failure, it withdrew its first conclusion once a retry showed that conclusion to be wrong.

**Did it accept the first suspect?**
In one case it did not. An intermittent reporting gap had been blamed on one system, and Claude Tag determined that the issue began in a downstream service. In the same test it spotted a design trap that a requester had missed and narrowed a feature request to a precise set of changes.

**How did it respond when told of a likely cause?**
Informed that an infrastructure outage probably explained one alert, it stood down, verified that nothing bad had slipped through, and flagged follow-up for after the outage cleared.

**Where does Fable come in?**
Carvana offered Fable to select power users outside engineering. A senior attorney used it on large transaction document sets, where it stayed consistent deep into long reviews. The attorney prized that Fable separated facts from estimates and pointed out gaps instead of filling them with plausible answers, explaining that "a confident wrong answer is far worse than no answer."